`onUserVideoStatusChanged` and `onUserAudioStatusChanged` are the Zoom Video SDK events that the partner-built Zoom plugin's Flutter guidance ties to UI state. When either one fires, the app should update its UI state from the event itself. The guidance, found in the anthropics/knowledge-work-plugins repository, says to avoid optimistic-only state, meaning state that is set on an assumed outcome and never updated from the events.